**Troubleshooting: the Managed Agents team did not come out cheaper than one frontier agent**

*Symptom.* You built a multiagent team in Claude Managed Agents (beta), with a frontier orchestrator such as `claude-fable-5-1` delegating reading to cheap workers such as `claude-sonnet-5-5`. You compared its bill with a solo frontier agent's bill, and the saving is small or absent.

*Cause 1: the two arms were held to different standards.* The authors of the Claude Cookbook orchestrator-pattern notebook observed that a solo frontier agent left to its own judgment reads far less, one source per fact, and costs less than the team. That result is a different product with lower rigor. Fix the verification standard for both arms, for example two independent fetches per fact, and then compare again.

*Cause 2: the briefs are too narrow.* A brief is the assignment that the orchestrator sends to a worker. Every worker thread pays a fixed setup overhead, so delegation has a floor cost. When the notebook's authors cut the same work into more, narrower briefs, their bill went up. Granularity has an optimum, so try fewer and broader briefs.

*Cause 3: nothing was delegated.* An orchestrator that answers from what it already knows charges you for a frontier round-trip with no benefit. In the notebook's printed output, check for `[spawn]` lines; a run without any started no workers.

*Cause 4: you are reading one sample.* The number of tokens consumed differs from run to run. A single solo-to-split cost ratio can therefore land high or low, and the dependable part is the structure, with the team's reading billed at the worker rate.